To slow the rate at which a Claude Enterprise group uses up its allowance, an admin looks at what moves spend before any limit is reached. That means the default model and effort level, the organization instructions, reusable customizations like skills and Projects, and how members manage agentic work. These levers govern the pace of consumption, while the upper limit itself is the job of a separate control, the spend cap.